The Amazon Bedrock listing for mid-conversation system messages (system instructions appended to `messages` after a conversation starts) covers the Messages API only and names nine models: Claude Fable 5 and 5.1, Claude Mythos 5 and 5.1, Claude Opus 4.8, 5 and 5.5, Claude Sonnet 5.5, and Claude Haiku 5.5. It omits Claude Fable 5.2, Claude Mythos 5.2, Claude Opus 5.6 and Claude Sonnet 5.6, all of which have the feature on the Claude API. Amazon Bedrock `bedrock-runtime` is listed separately with its own models.